SDK middleware for the Claude API is intended for cross-cutting concerns. In the Anthropic SDK, a middleware is code that runs before the HTTP client sends a request and after it receives the response. Typical uses include logging, custom retries, request annotation, and a fallback model for declined requests. A logging middleware, for instance, can print the method and URL of an outgoing request and then the status code of the response that comes back.